A weight criterion where lower is better would be won outright by any design listed with zero mass, even if that zero only stood in for a reading that never arrived. To avoid this false winner, a property that the CAD model failed to compute is left absent instead of being filled with zero, so the variant counts as unmeasured. The rule belongs to design-space-explore, the skill in Anthropic's Claude for Manufacturing plugin that generates model variants in Autodesk Fusion.